**Q: Someone told me the OAuth server for a Claude Office add-in connector has to live on the same domain as the MCP server. True? We'd like to point at our identity provider.**

Not true. On a third-party platform deployment, the authorization server can sit on a different origin, such as your identity provider's, provided the MCP server names it in protected-resource metadata. It gets no exemptions, though: every OAuth sign-in requirement still applies, open (dynamic) client registration included. It must also serve its own metadata, via RFC 8414 or OpenID Connect Discovery, with an `issuer` matching the entry in `authorization_servers`. Microsoft Entra ID, for example, can't be named directly, because it doesn't offer dynamic client registration.